**Worked example: changing one flow, then merging**

Suppose a developer is reworking one flow of a shopping agent whose eval suite follows the commerce-evals skill, part of the commerce-builder plugin in anthropics/commerce-agents. The steps below apply the skill's run pattern to that change.

*During the edit.* The developer runs the targeted set for that flow. The result to read is the failure set, meaning the cases that did not pass, and the baseline is the failure set from the previous run. Imagine the earlier run failed cases A and B, and the new one fails B and C. Both runs have two failures, so the overall score looks unchanged, yet A now passes and C is new. This is the reading that the skill asks for: diff the failure sets, because a topline that shifts by a point between live runs is noise.

*Explaining case C.* A case that starts failing after a change has two possible causes, according to the skill. Either the change broke the behavior the case pins, or the case had encoded a behavior that is now stale. The developer works out which applies. If the agent regressed, the agent is fixed; if the case was out of date, the case is fixed. In both situations the commit states which of the two it was.

*At merge.* The edit touches the agent, so merging it triggers the regression set, just as a merge to a skill, a tool description or a fixture would. Each case in that set runs over several trials, and the set passes or fails against its own pass threshold.